**Briefing: the Code with Claude London session on code as a commodity**

"When code is a commodity, what actually matters in product development" is a session from Code with Claude London, listed on claude.com. Its title poses a question, and its description answers it by pointing to three projects that it calls real builds.

One of them is a SaaS (software as a service) product, which the description says was built in 10 days. Another is a community spanning multiple cities, built on MCP (Model Context Protocol) integrations. The last is an advisory pipeline for enterprises.

The description draws one conclusion about the three builds taken together: writing the code was the easy part. It places the difficulty in three other areas, namely product judgment, context engineering and knowing what to build.

That conclusion lines up with the session's title. The title starts from the premise that code is a commodity and asks what matters in product development, and the description names three kinds of work that it says were hard in these builds. The finding is the session description's own account of its three projects.